**Nothing to move, still something to add**

An astronomy club's observing planner lets Claude use every tool on a remote sky-chart server. Reading that tool settings have moved, the volunteer developer concludes that his request has no settings and so needs only a new header.

His planner uses the MCP connector, a beta Messages API feature that connects to remote Model Context Protocol servers. In the deprecated `mcp-client-2025-04-04` format, a server entry without `tool_configuration` exposed all its tools. After migrating to `mcp-client-2025-11-20`, that server still gets an MCPToolset, an `mcp_toolset` object in the `tools` array. For the all-tools case it is minimal:

```json
"tools": [
  {
    "type": "mcp_toolset",
    "mcp_server_name": "example-mcp"
  }
]
```

He leaves out both `default_config` and `configs`, and sets `mcp_server_name` to the `name` in his `mcp_servers` entry.